Three hand-written wrappers are on the to-do list of a developer at a plant-nursery ordering site: one to make a branch, one to commit, one to push. He also wants a way to interrupt if the agent heads in the wrong direction.

Claude Managed Agents (beta) covers the wrappers with the GitHub MCP server, an external tool server through which the agent creates branches, commits changes and pushes them. In Python, with an SDK `client`:

```python
agent = client.beta.agents.create(
    name="Code Reviewer",
    model="claude-opus-5-6",
    mcp_servers=[
        {
            "type": "url",
            "name": "github",
            "url": "https://api.githubcopilot.com/mcp/",
        },
    ],
    tools=[{"type": "mcp_toolset", "mcp_server_name": "github"}],
)
```

The definition holds the server URL but no authentication token. With a `limited` environment, session creation fails with a 400 error unless the server's host is in `allowed_hosts` or `allow_mcp_servers` is `true`. For oversight, the session event stream lets him follow events and steer the agent while it opens the pull request.